Writers who want a set of ready-made content writing skills inside Claude can get 16 of them in a single plugin. The Claude marketplace on claude.com lists this bundle of practical Agent Skills under the name Content Writer Skills - Automations.app, and the listing page carries an "Add to Claude" option for adding it.